Three conditions together make a self-hosted Claude Managed Agents worker (beta) fail a work item over a missing value: the worker has memory support enabled, the session attaches memory stores, and the work item came without that value. In this situation the outcome is a failure rather than a session that runs without its memories. The value in question is the work item's `secret`, which C# and Go call `Secret`.